**Admin API reads of plugins and connectors stopped working**

*Our script lists connectors through Anthropic's Admin API using a key with `read:compliance_org_data`. It broke right after someone disabled the Compliance API. I thought the two APIs were independent, so why would that matter?*

They're connected in this case. While the Compliance API is off, keys can't use the `read:compliance_org_data` scope to read plugins, connectors, or connector requests through the Admin API. Your calls go to the Admin API, but that use of the scope depends on the Compliance API being on.

Once the Compliance API is turned back on, keys can read all three kinds of data again. To restore the script, have someone re-enable it with the **Compliance API** toggle, the same control that was used to turn it off.